**Q: What's the difference between long-form narrative and action minutes in the corporate-legal board-minutes skill? I'd guess narrative means directors get quoted.**

Generally they aren't quoted. As the board-minutes skill in Anthropic's claude-for-legal repository describes it, long-form narrative summarises the substance of a discussion: what questions were raised, what information was presented and what factors the board considered. Claude is told not to quote individuals unless the specific attribution matters legally.

Action minutes are much sparer. They note only what was presented and what action was taken, with no discussion content beyond "the board discussed the matter." Which style Claude should use depends on the house format shown in the user's seed documents.